Outtake's Recon Agent was live and running investigations as of Anthropic's July 22, 2026 article about it. Built on Claude using Claude Code and the Claude Agent SDK, it is a long-running autonomous cyber investigator. It gathers and classifies evidence from an impersonation event such as a cloned login page, follows leads to connected infrastructure, maps the adversarial network in a graph, and produces a report at the end.